A wedding-planning assistant on Claude Mythos 5.1 reads three things during a chat: the couple's own style brief, a guest spreadsheet that relatives can edit, and notes saved from earlier sessions. The developer used to paste all three into the system prompt. That broke preserved thinking, the Claude API check that ties each `thinking` block to the `system` prompt, tools and messages that came before it.

Moving the content into appended messages solves the mismatch, but the kind of message depends on trust. The style brief is a file the user expects Claude to follow, so it can go in a user message. The shared spreadsheet and the stored memory are text the user wouldn't expect Claude to trust, since other people can edit the first and the second is recalled material. Those two go only in a `tool_result`.